Eval scores collected on Claude Fable 5.1 need refreshing once requests go to `claude-fable-5-2`, since several behaviors differ even when the code stays the same. Effort level matters for some of them. Claude Fable 5.2 more often ends a turn before a long, multistep task is done at `low` and `medium` effort, while a lower level helps when easy requests take too long or cost too much. To measure this on your workload, rerun the evals and add an effort sweep, starting from the default of `high`.